Halfway through an interactive Claude Code session, Fatima types `/teleport` to pull remote work into her terminal. The reply opens with `Couldn't verify your organization's policy for cloud sessions.` Her colleague, on the same broken office network, ran `claude --teleport` from his shell and got a message starting `Cloud sessions aren't available:` with a named cause.

The difference comes from where each command ran. Inside a session, a command that needs cloud sessions, such as `/teleport` or `/web-setup`, gives the `Couldn't verify` message even where the shell would print the `Cloud sessions aren't available:` form. In-session, its second sentence reads `Check your network connection, then restart Claude Code and try again.`

So Fatima checks her connection, restarts Claude Code, and submits `/teleport` again.